"Malformed key" appears instantly, with no request in the vendor's logs. That is what the developer of an audiobook-proofing agent sees when a speech vendor's command-line program starts in a Claude Managed Agents sandbox. She has pasted the key into the vault again twice, suspecting a typo.

The key is fine. An `environment_variable` vault credential shows up in the sandbox as an opaque placeholder, and the real value replaces it only at egress, when a request goes out to an allowed host. Nothing is substituted inside the sandbox. A program that validates the credential's format locally, for example by checking that it starts with `sk-`, inspects the placeholder and may fail at startup.

The timing identifies the cause: a rejection before any network call means local format validation. When a vault credential doesn't fit a client, a custom tool lets her own application hold the key and make the call.